**Q: What can Claude actually do in Google Sheets?**

Through the Claude for Google Workspace add-on, which entered public beta on October 6, 2026, Claude can write formulas, create pivot tables, build native Sheets charts, and add new tabs. When a job involves joins or data cleaning, Claude can pull a range of cells into Python, then write the results back into the sheet. Anthropic describes starting from an empty sheet, attaching source files, and asking for a Q3 budget vs. actuals report with a tab for each team and a summary chart; Claude can flag anything that's over the budget.